Allegato I.7, art. 32, of D.Lgs. 36/2023 is the reference for the contract schema and the specifications in two parts that one Claude skill deals with, going through every item of the elenco prezzi, or price list. The document in question is the capitolato speciale d'appalto (special tender specifications), written as a project designer would write it. In the Claude marketplace, the Plintify plugin's listing assigns this work to its skill named capitolato.